**Listing profiles from a Google Cloud project**

Beatriz administers cloud infrastructure for an agricultural software company that reaches Claude through Google Cloud (Anthropic managed). She needs to see the organization's user profiles, and the snippet in her team's wiki uses a different host and an Anthropic API key variable that her machine lacks.

On Google Cloud (Anthropic managed), the beta List User Profiles endpoint, `GET /v1/user_profiles`, is called through `claude.googleapis.com`, with the project in the path:

```bash
curl https://claude.googleapis.com/v1/projects/$ANTHROPIC_GOOGLE_CLOUD_PROJECT/locations/global/claudeOrganization/invoke/v1/user_profiles \
    -H 'anthropic-version: 2026-10-21' \
    -H "Authorization: Bearer $(gcloud auth application-default print-access-token)"
```

She sets `ANTHROPIC_GOOGLE_CLOUD_PROJECT` to her project. The location in the path is `global`, and `/v1/user_profiles` follows `claudeOrganization/invoke`. The bearer token comes from `gcloud auth application-default print-access-token`, which runs inline each time the command executes. By default, the listing starts with the newest profiles.